To tell Claude Code's auto mode classifier which namespaces, hosts, or containers are production, use Sensitive remote targets. To mark infrastructure resources that shouldn't be applied or destroyed unless you name the change, use Protected IaC scopes. A third entry, Sensitive data locations & audiences, completes the group. Together they define what the protective rules handle as high-risk, and they are the sensitivity slots of `autoMode.environment`.